The Claude Plugins API, which includes the Get Plugin endpoint `GET /v1/organizations/plugins/{plugin_id}` for retrieving a Plugin by ID, is available to Claude Enterprise organizations only. Two groups are shut out: Claude Platform organizations, also called Claude Console organizations, and organizations that have HIPAA readiness enabled. An organization in either group cannot use the Plugins API.